Writing only inside their own unit's directory is the restriction on two agents, `scaffolder` and `uplift-migrator`, in Anthropic's Code Modernization plugin for Claude Code. Six other agents complete the set: `version-delta-analyst`, `test-engineer`, `security-auditor`, `architecture-critic`, `business-rules-extractor` and `legacy-analyst`. Any of the eight may be started by one of the plugin's commands or called directly.